**Q: I figured that if my guard hook crashes, Claude Code blocks the command to be safe. Right?**

No, it works the other way. When a `tool.call` hook in a Claude Code mod throws or times out, Claude Code skips the hook, and the command goes on as it would without the mod. A hook written to refuse `git push --force`, for example, refuses nothing on a call where it fails.

To refuse the command in that situation, chain a `.catch` handler onto the registration that `on` returns when you register the hook. That handler is separate from any `catch` block inside the hook's own body, so having a `try`/`catch` in the hook doesn't replace it.